The tool server for a greenhouse monitoring dashboard has a non-public address in an unusual range. The developer wants an agent to read sensor data from it, but the private hostname option doesn't apply.

In self-hosted Claude Managed Agents, private hostnames are meant for names resolving into `10.0.0.0/8`, `172.16.0.0/12`, or `192.168.0.0/16`. When the Model Context Protocol (MCP) server, which supplies the agent's tools, is in another range, or when you don't control its DNS records, allow its IP address instead:

1. Add the address to `mcp.allowed_hostnames` in the settings file.
2. Apply the change.
3. Use the address in the agent's MCP server URL.

The MCP server's certificate must include the address, so the developer checks that before switching the URL. Listing it also requires trusting the other allowed MCP servers, since they can redirect requests to the address.